**Q: Writing reconnect logic in Java, and some subagent calls show up twice. How do I build a clean pending list?**

The duplicates appear because the primary thread also lists its subagents' calls, so keep one entry per call. For a Claude Managed Agents session with async tools (beta, header `managed-agents-2026-04-01`), start with two groups: custom tool calls, and calls whose `evaluatedPermission` is `ask`. That spelling applies to Java and PHP; C# and Go use `EvaluatedPermission`, and the base name is `evaluated_permission`.

Next, remove what's already answered. Drop any call that has a result on the thread that made it, and any built-in or MCP call with a confirmation on that thread. Later steps filter by thread state and by your own record of started calls.